**API keys on Team and Enterprise plans**

An API key for an MCP server, the long password that Claude sends with every request, is shared on Team and Enterprise plans. An Owner enters one key in the Claude app, and all members use it. Because every member's requests carry the same secret, the MCP server must not rely on the API key to identify a person. A server that needs to know who each user is should use OAuth, where each person signs in with their own account.